**Retrieve Message Batch results with curl (Claude API)**

Retrieve Message Batch results streams a Message Batch's output as a `.jsonl` file, with one JSON object per request on each line. On the Claude API, the curl call targets `api.anthropic.com`, places the batch ID in the path, and sends a version header plus the API key:

```bash
curl https://api.anthropic.com/v1/messages/batches/$MESSAGE_BATCH_ID/results \
    -H 'anthropic-version: 2026-10-21' \
    -H "Authorization: Bearer $ANTHROPIC_API_KEY"
```

Results may arrive out of request order, so match them using `custom_id`.